A job on Claude Opus 4.6 with 10 million input tokens and 2 million output tokens costs $100 at base rates: $50 for input at $5 per million tokens and $50 for output at $25 per million tokens. The same token volume can be billed at $50 instead, because one kind of request is half price on both input and output. That 50% discount belongs to the Batch API.